On a busy afternoon, a recipe-scaling app for commercial bakeries got a normal response from Claude even though the stronger model it consults had been unreachable. The developer had wrapped the call in a try/except, and nothing was ever caught.

That is how the advisor tool, a beta feature of Claude's Messages API (header `advisor-tool-2026-03-01`), reports trouble. The tool lets an executor model ask a more intelligent advisor model for guidance mid-generation. A failed advisor call does not fail the API request. The failure is written into the `content` of the `advisor_tool_result` block:

```json
{
  "type": "advisor_tool_result",
  "tool_use_id": "srvtoolu_abc123",
  "content": {
    "type": "advisor_tool_result_error",
    "error_code": "overloaded"
  }
}
```

The executor receives this error and carries on with no further advice. To notice such failures, the bakery app should check each result block for a `content.type` of `advisor_tool_result_error` and log the `error_code`.